To save setup time, a developer of a language-tutoring chatbot compares reasoning depths inside one long Claude API conversation: ten turns at one value, then she changes the request's setting and continues for ten more. The cost figures around the switch look odd, and she cannot tell which value is cheaper.

Her method disturbs the measurement. Changing top-level effort, the request-wide `output_config.effort` value that scales thinking and tool-call depth, in the middle of a session invalidates the prompt cache. Losing the cached prefix distorts the cost comparison, because the numbers now reflect the cache loss as well as the effort level.

For an effort sweep on a Claude model that exposes the parameter, each level belongs in a separate session. She should start a fresh session for every level, hold top-level effort fixed throughout it, and compare the session results afterward.